To prepare a proposed change for approval, a user of Anthropic's Operations plugin describes the change and receives an impact analysis, a risk assessment, a rollback plan and a communication template. The plugin's README summarizes this workflow as creating a change management request with impact analysis, rollback plan and approval routing. The Operations plugin is part of anthropics/knowledge-work-plugins, and the slash command for this job is `/change-request`.